**Q: Does the Legal Builder Hub's allowlist start out blank, so I have to find every skill registry myself?**

No. The allowlist is the file that declares which registries, publishers, and MCP connectors community skills may use, and the default one in the Legal Builder Hub plugin (part of Anthropic's claude-for-legal repository) ships with three community registries already configured. The repository's maintainers say that they have reviewed these three:

- lpm-skills
- Lawvable's awesome-legal-skills
- Lawvable's agent-skills

The allowlist is separate from the registry list in your practice profile, `~/.claude/plugins/config/claude-for-legal/legal-builder-hub/CLAUDE.md`, which the README says ships empty except for `lpm-skills`. You can add registries of your own with `/legal-builder-hub:registry-browser` or by editing the allowlist.